**Our outgoing invoices come from an e-shop, and a few older ones live in a spreadsheet that I keep by hand. Is there a way to get them into wflow.com with Claude?**

The Wflow plugin in the Claude marketplace has a skill for this, called `issued-invoices-import`. It imports issued invoices, which are the outgoing ones, that were created in another system. The plugin's listing names an invoicing tool, an e-shop, an ERP and a hand-kept Excel file as such systems, so both of your cases fit.

The skill takes the data from any xls, xlsx or csv file and imports it into wflow.com through the wflow MCP. You need the wflow MCP server, which the plugin requires.